One Claude chat conversation may wait roughly 90 seconds for a person to complete a form, while another waits just short of four minutes. In one the clock runs per answer, in another it runs from the moment the tool call began, and a conversation can also have the two clocks at once. This variation describes the maximum time to answer in MCP elicitation, the specification 2026-07-28 feature that lets a remote MCP server ask for input mid call.